**Q: Is there somewhere my MCP server can give the model general tips on using it? I was thinking of pasting all my tool descriptions there too.**

Use the optional `instructions` string in the `DiscoverResult` that your server returns for `server/discover`, defined in Model Context Protocol (MCP) version 2026-07-28. It holds natural-language guidance about the server and its features. A client can use it to give an LLM a better grasp of the available tools, for instance by placing it in a system prompt. Leave the tool descriptions out: the text should not repeat what they already say, and should concentrate on what helps the model use the server effectively. The specification's example is short:

```json
"instructions": "This server provides weather and resource utilities. Prefer `get_weather` for forecast lookups."
```